Tomasz does operations for a design agency, and his manager has asked who actually belongs to the company's Claude organization. A day later the question narrows to one contractor whose user ID Tomasz already has.

Two read calls among the Claude API's beta Organization endpoints answer these questions. List Users returns the members of the organization:

```
GET /v1/organizations/users
```

Get User fetches a single member, identified by user ID:

```
GET /v1/organizations/users/{user_id}
```

For the manager's first request, Tomasz calls List Users to see the membership. For the contractor, he puts the known ID in place of `{user_id}` and calls Get User, which retrieves just that one member. Both calls use the `GET` method and differ only in whether the path ends at `/users` or carries a user ID.